**My team keeps its work on the no-cows board. If we get the No Cows plugin for Claude, is it only for looking up cards, or does it reach further than that?**

It reaches further than cards. The marketplace listing for No Cows on claude.com names these parts of the no-cows board: what is next, cards, goals, the Story, Jev's lessons and filing items. Board management is included as well, which the listing spells out as claim, move, comment, label, propose and open a PR. All of it runs through the no-cows MCP connector, which links Claude to the board.